**Q: I'm new to this. If I ask Claude to write unit tests for my module, how does the test file come into existence? Can the editor tool only modify files that are already there?**

It can make new ones as well. The Claude API's text editor tool (`str_replace_based_edit_tool`) has a `create` command that produces a new file with the content Claude specifies. Three parameters describe the request: `command` must be `create`, `path` says where the new file belongs, and `file_text` holds the content to write. The `input` of such a `tool_use` block looks like this:

```json
{
  "command": "create",
  "path": "test_primes.py",
  "file_text": "import unittest\nimport primes\n"
}
```

Because the tool runs client-side in your environment, your code is what writes `file_text` to `path`.